A second-hand furniture marketplace asks Claude whether a new listing duplicates an existing one. The test reports one number, the share of correct answers, yet sellers complain that honest listings get hidden while buyers keep seeing repeats.

This test set holds both positives (real duplicates) and negatives (unique listings). For such a set, the `/claude-api build-eval` workflow proposes the confusion-matrix metrics, precision, recall and specificity, instead of accuracy alone. Precision is the share of flagged listings that really are duplicates. Recall is the share of real duplicates that were caught, which speaks to the buyers' complaint. Specificity is the share of unique listings correctly left alone, which speaks to the sellers'. A single accuracy figure blends these kinds of error together, so the developer reports all three for the eval.